A workspace can gain Access Transparency, the record of Anthropic personnel access to covered data, through a change to a different setting. On Claude Platform or Claude Models on Google Cloud (Anthropic managed), that change enables it for the affected workspace, with no way to disable it afterward. An Organization Admin gets the ability to make the change by way of accepting the terms for the Enterprise Frontier Safeguards beta. The setting is Anthropic Human Review, and the trigger is turning it off.